**Get Bundle Repositories (Claude API, beta)**

Get Bundle Repositories is a beta endpoint of the Claude API for Claude Tag Bundles:

```
GET /v1/organizations/claude_tag/bundles/{bundle_id}/repositories
```

It returns the GitHub repositories that the given Bundle grants Claude write access or read-only access to, and it reports them by their current names. Two kinds of access are omitted from the result: access to a personal account's repositories, and access that Claude's GitHub App cannot use now.